A researcher studying open-source governance is puzzled by a gap. A group working on agent workflow instructions formed on 2026-02-01, yet its first charter is dated ten weeks later, and she wants to know what defined its purpose in between.

The group is Skills Over MCP, part of the Model Context Protocol (MCP) community, and it deals with agent skills, meaning structured instructions for agent workflows. Its initial charter was formalized on 2026-04-14 from the README of the experimental-ext-skills repository. That README had served as the de facto charter before the MCP charter process was established via SEP-2149. To trace the history, she can look at https://github.com/modelcontextprotocol/experimental-ext-skills, the repository whose README played that early role, and at pull request 2149 of modelcontextprotocol/modelcontextprotocol for SEP-2149.